**Code review: an Activity Feed ingestion loop for the Claude Compliance API**

The pseudocode under review reads new activities with a saved cursor:

```text
cursor = stored_cursor
loop:
  page = GET /v1/compliance/activities?before_id={cursor}&limit=5000
  store(page.data)
  if page.first_id is not null:
    cursor = page.first_id
  if not page.has_more: break
persist(cursor)
```

**Pagination: approved.** The loop runs until `has_more` is `false` and persists the cursor only afterward.

**`store` needs to tolerate repeats.** Suppose the process fails after storing two pages. The cursor was never persisted, so the next run starts from the old value and fetches those pages again. This fits the feed's at-least-once behavior: a correct traversal returns each activity one or more times, and retries after a partial failure can re-deliver stored ones. Please make `store` skip any activity whose `id` is already present.

**Drop the planned comparison against a server total.** The pull request notes propose checking the stored count against `total_count`. Compliance API list endpoints don't return that field, and they return no checksum either. Log these values for each run instead: the cursor the run began from, the terminal `last_id`, how many records were exported, when the run took place, and the final page's `request-id`.

**Remove the proposed "no views" alert.** The notes also suggest an alert whenever an hour contains chat messages but no `claude_chat_viewed` activities. Types in the `claude_*_viewed` family depend on how each app loads content, so such an hour doesn't by itself mean the export lost anything. Trust the traversal, backed by an overlap or reconciliation pass.